Ingrid, a freelance designer who writes a little code, wants a preview card whose drop shadow can be switched off completely, and which otherwise has adjustable offset, blur and strength.

The design-playground template of the playground skill (Playground plugin, GitHub repository anthropics/claude-plugins-official) shows this in its `renderPreview()` example, which applies state values to the inline styles of a preview element. The shadow is set conditionally:

```javascript
const el = document.getElementById('preview');
el.style.boxShadow = state.shadow
  ? `0 ${state.shadowY}px ${state.shadowBlur}px rgba(0,0,0,${state.shadowOpacity})`
  : 'none';
```

When `state.shadow` is true, the shadow string is assembled from three values: `state.shadowY` for the vertical offset, `state.shadowBlur` for the blur, and `state.shadowOpacity` for the opacity of the black color. The horizontal offset stays at 0. When `state.shadow` is false, `boxShadow` becomes `'none'`, which is the off state Ingrid wants, whatever the other three values hold.